**Does `core.getIDToken()` save the token somewhere for me? First time wiring GitHub Actions to Claude.**

The call returns the token to your script, and you write it to a file yourself. For Workload Identity Federation with the Claude API, the JavaScript step runs in `actions/github-script@v8` and has three lines: load `fs`, await the token with the audience as the argument, and write the result out.

```yaml
- name: Fetch GitHub OIDC token
  uses: actions/github-script@v8
  with:
    script: |
      const fs = require('fs');
      const token = await core.getIDToken('https://api.anthropic.com');
      fs.writeFileSync('/tmp/gha-jwt', token);
```

After this step, `/tmp/gha-jwt` holds GitHub's signed JWT, ready to be exchanged for a short-lived Anthropic access token. Remember to declare `id-token: write` on the workflow or job, because GitHub issues the token only to jobs that request it.